Seeing an expiry well beyond 30 days on a Claude Enterprise MCP tunnel's server certificate doesn't confirm that the daily renewal functions, since renewal signs a new certificate only when 30 days or less remain. Repeat the check after the date you saw comes within 30 days. If the certificate then shows a date noticeably nearer than about 30 days, or one already gone, treat it as expired or not renewing.